A technology reporter is puzzled by a claim that an AI tool fixed bugs in files it never saw, and he wants the mechanics. The claim comes from Anthropic's customer story about Wiz, where engineer Liron Levin developed what his team calls "polymorphic zero-knowledge debugging." After Wiz deployed a Go PDF library migrated with Claude Code, 1% of results differed from the original, and the customer data involved had to remain on-premises. Levin would ask Claude Code to generate a diagnostic tool that extracts only structural, non-sensitive information about a problematic file. He would run that tool in a secure sandbox environment and feed the redacted output back to Claude. Through five to ten iterations per file, the story says, Claude could identify and fix bugs without ever seeing customer data. The team resolved 20 to 30 distinct issues this way.